Permission prompts, denials, or request errors can appear in Claude Code auto mode from February 16, 2027, on an install that is too old. To keep auto mode checking actions, act before that date. Get any gateway to let the server's checks through, drop `CLAUDE_CODE_AUTO_MODE_SERVER=0` (and `CLAUDE_CODE_DISABLE_EXPERIMENTAL_BETAS=1` where the gateway doesn't require it), and restart, since `/clear` won't do. Each install also needs an update, and each setup should be tested to see whether the server checks it. The minimum version for both the update and the test is v2.1.345.